**Worked example: reviewing business rules in the pane's deck**

A reviewer is using the code-modernization plugin for Claude Code with its early-access live pane turned on. The plugin's agents have written `BUSINESS_RULES.md`, and she wants to check the top-priority rules. The command has the form `/modernize-review-pane [flagged|p0|all] [filter]`, and she types:

```
/modernize-review-pane p0
```

A deck of rule cards opens in the band above the prompt. Every card gives the rule, its citation, a Given / When / Then, the suspected defect and the question for an SME (subject-matter expert). Once a rule has a verdict, its card shows that verdict and the reviewer's note too.

She keeps the prompt empty, because the keys work from an empty prompt. On the first card she presses `6` to see the cited legacy lines, agrees with the rule and presses `1` to confirm it. The second rule misreads the code, so she presses `2` to mark it wrong. The third needs a conversation, and `3` sends it to discussion. She skips the fourth with `5`, later returns to an earlier card with `4`, withdraws a hasty verdict with `7`, and closes the deck with `0`.

Her verdicts land in `analysis/<system>/RULE_REVIEWS.json` and in a readable `RULE_REVIEWS.md` with the columns `Rule | Verdict | When | Title | Note`. `BUSINESS_RULES.md` itself is never edited.

Two of her choices change what happens next. The rule she marked wrong will not serve as a test oracle. The high-priority rule she sent to discussion stops the build commands until it is settled. The pane lists both under **Attention**, and later x-ray notes, the analysis context attached when Claude reads a legacy file, mention them.